**Q: Is the `strategic-brief` command in the claude-cookbooks chief of staff agent a Python script that parses its arguments?**

No, it is a Markdown file, not code. In Anthropic's claude-cookbooks repository, the Claude Agent SDK chief of staff example defines `strategic-brief` in `strategic-brief.md`. The file opens with YAML frontmatter, a metadata block between two `---` lines, holding a `name` field and a `description` field. The prompt body follows, and its first line uses the `$ARGUMENTS` placeholder to stand for the topic of the brief:

```markdown
---
name: strategic-brief
description: Generate a comprehensive strategic brief by coordinating analysis from both financial and talent perspectives
---

Create a strategic brief on: $ARGUMENTS
```

The remainder of the file is plain instructions to Claude about which subagents to use and what the brief should contain.